**Q: What do the options in Claude Code's "This session belongs to another account" dialog do?**

The dialog appears when your sign-in changed after the conversation started, and its options let you choose which sign-in to use.

- **Change login** returns you to the original sign-in. Log in to the account and organization shown in the **Started as** row.
- **Copy to … and continue** keeps your current sign-in and has you work in a copy of the conversation.
- **Continue, and don't ask again** keeps your current sign-in and keeps working in the original conversation.

With either of the last two, your current account receives the conversation's history, including files Claude read. **Continue, and don't ask again** also lets your other sessions from the original sign-in share their history with the current account, with no dialog.